**Getting the first resource's ID from Python**

You hold a session object and want the `sesrsc_01ABC...` style identifier of a resource on it, for example to rotate a mounted GitHub repository's token. Pass the session ID to the listing call, take element zero of `data`, and read its `id`. For Claude Managed Agents (beta), the Python listing method is `client.beta.sessions.resources.list`.

```python
listed = client.beta.sessions.resources.list(session.id)
print(listed.data[0].id)  # "sesrsc_01ABC..."
```